**When compaction happens and what follows it in the Claude beta Messages API**

The act of sending the compaction parameter makes the Claude beta Messages API compact a conversation, that is, summarize it in a signed `compaction` block. No trigger has to be set or reached, and no flag exists for pausing. Once the block is produced, nothing further is sampled. This is how the object named `BetaCompactionConfig` works.